Amara, the owner of a design agency, wants Claude working in Asana from Slack by lunchtime. The quickest route looks like pasting in a token from her own login, which can see every project the agency has.

Claude Tag warns against exactly this. The credential attached to a connector becomes Claude's account in that tool, and anyone in a channel where the connector applies can use it through Claude. With Amara's token, each member of those channels would reach Asana through Claude with her level of access. She should instead connect a dedicated identity that she controls, created specifically for the agent. The old shared bot key that her automations use is the wrong choice as well. For Asana, the recommended pattern is a dedicated user seat for the agent, with a personal access token taken from that seat.